Multiple storylines, flashbacks and shifting points of view are common across a 100+ page screenplay, and they are held together by lines of dialogue, descriptions of scenes and action, and transitions. An ordinary summary from a large language model does not capture the nuance and subtext in a document built this way. That is the assessment given in Anthropic's case study of Jumpcut, the company behind the Claude-powered script analysis tool ScriptSense.